**Decision guide: did Anthropic receive our Safety Case response?**

In the Enterprise Frontier Safeguards beta, a Safety Case is Anthropic's request that your team investigate certain messages. It arrives as a JSON file in your Case bucket, the customer-owned bucket selected for this purpose. After you write a response file with your findings, two fields in the Safety Case file guide your next step: `status.type` and `status.reason`.

| What the Safety Case file shows | What it means | What to do |
| --- | --- | --- |
| `status.type` is `open`, a day after your write | The response may be invalid, and Anthropic does not report invalid files | Check it against the validity rules, then replace it |
| `closed`, with `status.reason.type` equal to `responded` | Anthropic has received your response | Treat receipt as confirmed |
| `closed`, with `status.reason` equal to `null` | The file does not settle the question | On Claude Platform, read the case through the Safety Cases API |

The last row is easy to misread. A `null` reason is no evidence that your response went missing, since the field can be `null` while Anthropic holds your answer. The file alone cannot tell you more. On Claude Platform, the Safety Cases API fills that gap because it always returns a reason for the closed case.

Writing another response file is the wrong reaction to a `null` reason. Closed cases stay closed, and Anthropic ignores files written after closure. Replacement belongs to the first row only, where the case remains open and no valid response has been read.